**Q: Last week I brainstormed product names with Claude in one of those ghost-icon chats. Today I asked it to look through our earlier conversations for the list, and it found nothing. Is search broken?**

Search is working as intended. The ghost icon starts an incognito chat, a temporary conversation that isn't saved to your chat history, and Claude doesn't pull information from incognito chats when it searches previous conversations. A closed incognito chat also can't be reopened, so copy out anything you want before you end one. For a chat that skips Claude's memory but remains searchable from your other conversations, use a regular chat and turn off "Memory" in the "+" menu before your first message.